**The `product` filter dimension**

`product` is a `filter[]` dimension on the Claude API's Get Skill Usage endpoint, which serves Claude Enterprise organizations whose API key has the `read:analytics` scope. It accepts five values: `chat_cowork_unified`, `chat`, `claude_code`, `cowork` and `office_agent`. One value is conditional: `chat_cowork_unified` is accepted only where Chat and Cowork unified is available.

```http
GET /v1/organizations/analytics/skills?date=2026-03-02&filter[]=product:claude_code
```